Claude can call an authenticated API from a Claude Code cloud session without the key being stored inside the session's VM. You save the key on the cloud environment along with a list of hosts, and Anthropic's agent proxy inserts it into requests for those hosts once they have left the VM. The protection has a limit: an API that echoes the key in its response lets the session read it, so choose a key with narrow scope. A key or token stored this way is called a network secret.